The MCP connector (beta) lets the Claude Messages API call tools on remote Model Context Protocol (MCP) servers, and with the `mcp-client-2026-11-21` header those tools can return images. Such an image reaches Claude before the developer's code has any chance to inspect it. It can also contain text intended to steer Claude, a risk known as indirect prompt injection. For that reason, developers should connect only MCP servers that they trust.